**Letter to a new teammate: getting dependable tool calls from Claude Opus 5.6**

Welcome to the order-tracking project. Our assistant uses the Claude Messages API with Claude Opus 5.6 and a client tool, `find_order`, which our backend executes. You will notice that we never force a call to it, and I want to explain why.

Forcing means setting the `tool_choice` parameter to type `any` or `tool`. Claude Opus 5.6 rejects both with a 400 error. So do Claude Opus 5.5, Claude Fable 5.2 and 5.1, Claude Mythos 5.2 and 5.1, and Claude Sonnet 5.6 and 5.5. We therefore keep the default type, `auto`, and tell the model in the prompt when `find_order` should be used. Claude Opus 5.6 might still answer without calling it, so our code looks for a `tool_use` block, the content block that represents a call, before going on.

The definition carries `"strict": true`. That is strict tool use, and it makes each completed call match the tool's `input_schema`, the JSON Schema for its parameters. Please don't confuse it with structured outputs, which is set in `output_config.format` and gets a response that follows a JSON schema. That JSON can be missing or incomplete unless `stop_reason` is `end_turn`.

When you edit the tool, start with its `description`, the biggest factor in tool performance. Say what the tool does, when to use it and when to leave it alone, what each parameter means and changes, and which limitations apply.

Our tool also takes a nested date range and several optional filters. Nested objects, optional parameters and format-sensitive inputs are the cases for `input_examples`, an array of example input objects in the tool definition. If you change the schema, recheck them, since each example has to remain valid against `input_schema`.